Hana, a wedding photographer, publishes no rates on her website. She plans to get help with proposals and worries that a made-up figure could end up attached to her business.

The onboarding skill in Anthropic's Small Business plugin, smb-onboard, handles this through what it calls price positioning: whether a business is premium, budget or mid-market. Its website-research reference tells Claude that this positioning is inferred, not guessed as a number. The result for Hana would be one of those categories, with no invented dollar amount. Price positioning feeds the plugin's proposal and marketing skills, which is where she expects to use it. The reference also tells Claude to say when something is inferred rather than read and to show its findings before storing them, so she can correct the category.